**Q: Which supporting files does growth-pulse rely on, and what's in each?**

Four reference files accompany the growth-pulse skill in Anthropic's Small Business plugin (repository anthropics/knowledge-work-plugins). `reference/data_sources.md` maps connectors to metrics and includes fallbacks. `reference/thresholds.md` holds the status cutoffs for each of the five views, which are channel trend, funnel conversion, campaign return, product performance and customer sentiment. The exact output structure of the report is set out in `reference/output_template.md`. Finally, `reference/gotchas.md` covers the failure modes that produce confidently wrong growth advice.